**Glossary: fields that are easy to misread in Claude Code Analytics API records**

These entries define terms in responses from the Claude Code Analytics API, the Admin API endpoint for daily aggregated Claude Code metrics.

**`actor`.** The object naming who performed the Claude Code actions. It comes in two types, determined by how the session authenticated.

**`user_actor`.** The type for people who authenticate through OAuth, which is how most users appear. Its identifier is `email_address`:

```json
{ "type": "user_actor", "email_address": "developer@example.com" }
```

**`api_actor`.** The type for usage authenticated with an API key. The identifier here is `api_key_name`, so a report keyed on email addresses alone has nowhere to put these records.

**`customer_type`.** Either `api` or `subscription`. Neither value widens what the data covers: each record describes Claude Code usage on the Claude API that was authenticated against your Claude Console organization.

**`tool_actions`.** Counts of proposals that the user accepted or rejected, kept under `edit_tool`, `multi_edit_tool`, `write_tool` and `notebook_edit_tool`.

**Acceptance rate.** A figure you compute from `tool_actions`, one tool type at a time, as `accepted / (accepted + rejected)`. An `edit_tool` entry with `accepted` at 45 and `rejected` at 5 gives 45 / 50, or 90 percent. A `write_tool` entry with 8 accepted and 1 rejected gives 8 / 9, about 89 percent.

**Record.** One combination of dimension values. Because an actor can have several records on one day, its daily totals are the sum across them.